Diego's data-migration agent hands work to helper agents, and some of those helpers hand parts of it to helpers of their own. He wants each middle-level helper to hold on until its own helpers have finished, and he has been spelling that out in every prompt.

These helpers are subagents, agents that another agent starts. Version 0.3.328 of the Claude Agent SDK for TypeScript changed subagents to wait for their own subagents by default when this variable is set:

```
CLAUDE_CODE_FORK_SUBAGENT=0
```

The change is tied to that condition. Diego's deployment already sets `CLAUDE_CODE_FORK_SUBAGENT=0`, so moving to 0.3.328 or later makes waiting the default for his nested subagents.